Eight problems are singled out as common in accessibility audits. Three involve something missing from the page: form labels, alt text on meaningful images, and ARIA landmarks. Two concern moving through the interface: interactive elements with no keyboard access, and focus traps in modals. The rest are insufficient color contrast, media that auto-plays without controls, and time limits that offer no extension option. This list belongs to accessibility-review, the WCAG 2.1 AA audit skill of the Design plugin in Anthropic's knowledge-work-plugins repository.